**Zoom Meeting SDK: no bot support**

The Zoom Meeting SDK does not support bots. The Zoom plugin for Claude, a partner-built plugin in Anthropic's `anthropics/knowledge-work-plugins` repository, states this in the AI Companion reference of its meeting-sdk skill. That reference covers AI Companion features in embedded Zoom meetings and lists "No bot support" among its limitations, with the note "Meeting SDK is for human use only". The same reference says AI notetakers are also unsupported, and it directs bot or automated AI processing to RTMS.